Action items, decisions and open questions can be pulled by Claude from any recording or from a whole series of meetings that a user has captured. The Claude marketplace listing that describes this ability puts it under the heading "Summarize and extract." The integration that provides it is Wispr Flow, which the user first connects to Claude.